Suppose Claude Tag works out how a tool handles auth headers, pagination or rate limits while helping in one Slack channel. That knowledge is useful beyond the channel, as is the correct way to call a given API or a runbook that other teams would reuse. An organization keeps material of this kind as skills, which reach every channel under the scope they're attached to. The place to store it is the skills repository rather than channel memory.